Clawifi is a plugin in the Claude marketplace, made by ReARC Labs Inc. Its listing carries the label "Anthropic verified". According to that listing, the plugin is an "Agent-native internet gateway" for working with web content through the hosted Clawifi API. ReARC Labs Inc. is credited as the maker, while the verification label names Anthropic.